**Free-form in, free-form out**

Every exchange with Claude has two sides: the instructions that go in and the output that comes back. If your own customers (end customers) can send open-ended instructions and get open-ended output, Claude Platform calls what you provide a promptable offering. Once your product reliably restricts what they can instruct, what they can receive, or the two together, the term becomes non-promptable offering. The word "reliably" is part of the definition, so a limit that doesn't hold doesn't change the name.